**Reaching a local service through a socket file**

On his Mac, Arjun has an agent whose confined commands must talk to a local helper service through a socket file. While he is at it, he considers opening the Docker socket too.

The TypeScript Agent SDK provides `allowUnixSockets` in `SandboxNetworkConfig`, set under `network` in the `sandbox` option of `query()`. It is macOS only, has the type `string[]`, defaults to `[]`, and lists Unix socket paths that processes can access:

```typescript
sandbox: {
  enabled: true,
  network: { allowUnixSockets: ["/tmp/helper.sock"] }
}
```

The option can grant access to system services that reach outside the sandbox. Allowing `/var/run/docker.sock`, for example, effectively grants full host system access through the Docker API and bypasses sandbox isolation. Arjun should allow only the sockets that are strictly necessary and understand the security implications of each.